Linking a Claude API request to a user profile happens in two stages in TypeScript. First the app gets hold of a profile: a new one from `client.userProfiles.create(...)`, a known one from `client.userProfiles.retrieve(id)`, or one of the results of `client.userProfiles.list()`. These calls are in a non-beta namespace. Second, the app sends its message with `client.messages.create` and puts the profile's id in the field `user_profile_id`.